A sales engineer reopens last week's demo deck and sees her old exchange with Claude already on screen. Later she saves a copy for another customer, and this time the old exchange does not open by itself. The difference puzzles her.

Both behaviors are how Claude for PowerPoint works. Opening the Claude pane in a presentation where she has used it before reopens her most recent conversation in that presentation, with a notice saying so. To begin fresh, she selects New chat. In a copy of the presentation, or in the same presentation under another name or folder, the pane only offers that conversation, and she selects Continue to reopen it. This history is stored locally in the browser and is not synced across devices.